# Prompt review: a SOX documentation request for Claude Cowork

A controller plans to document a process in Claude Cowork and submits this draft for review:

```text
Update last year's narrative. I'll ask for the matrix and flowchart afterwards.
```

**Comment 1: the anchor is wrong.** The draft starts from the old document. Opening with the current state, as in "Here's how this process actually runs," grounds the work in operational reality instead of last year's narrative. The matrix then matches what auditors will walk.

**Comment 2: the outputs are split.** The process narrative, the risk and control matrix (RCM) and the flowchart describe the same steps. Naming all three in one prompt keeps them consistent with each other, so a given step number refers to the same step in every file.

**Comment 3: nothing asks for gaps.** Add a request to "flag any step where a control looks missing." Gaps found while documenting are still easy to fix.

The revised prompt addresses all three comments:

```text
Here's how this process runs. Write the process narrative in our standard format, build the risk and control matrix mapping each risk to its control, owner, and frequency, and draw the flowchart. Flag any step where a control looks missing or a segregation of duties issue shows up.
```

**Optional addition.** Appending "flag anything you're not confident about" tells the reviewer where to look first when the draft comes back. That flag marks Claude's uncertainty, while the missing-control flag marks weak points in the process itself.